**The cost of clearing a blocker during a Helm upgrade**

Uncommitted work is lost when you end a transaction that stands in the way of a self-hosted Claude Managed Agents migration, so waiting for it is preferred where possible. The blockage shows up as `a migration still waits for {lock}` or `the database ended a migration's wait for {lock}` repeating in the migration log. If waiting isn't an option, identify the blocker's `pid` from that log line, or else from `pg_blocking_pids(pid)` on the waiting migration's `pg_stat_activity` row, and run `SELECT pg_terminate_backend(<pid>);`. Once the Job has finished or failed, repeat `helm upgrade`.